**The `citations` list on a Claude API text block**

The `citations` attribute of a text block in a Claude API response is a list, and it can hold several entries. In the Claude Cookbook's PetWorld customer support example, one passage about tracking numbers carries two citations of type `char_location`, the format used for plain text documents. Both point to the help center article "Order Tracking Information", each to a different sentence. After formatting, the passage ends with the markers `[1] [2]`. Code that displays citations should iterate over the whole list instead of reading only the first entry.